**I'd like to read the tags on one of our projects and then change them, all from a Rust service. Is there a list call, or an add call, or how does that work?**

Neither `list` nor `add` exists here. The Anthropic Rust SDK gives you a read method and a write method on the beta resource `client.beta().organization().apps().projects().tags()`, both aimed at `/v1/organizations/apps/projects/{claude_project_id}/tags`.

`retrieve(TagRetrieveParams)` sends a `GET` to read the project's tags, and `update(TagUpdateParams)` sends a `POST` to change them. The project is identified by `{claude_project_id}` in the path. Whichever method you await, the result has the same type, `BetaProjectTags`, so reading tags does not return a `Page`.